**Workspace name in the KMS condition?**

*Can I allow a Claude workspace in my AWS KMS key policy by typing its name, like "analytics"? If not, what goes there and under which key?*

The policy doesn't match on names. For Anthropic CMEK (customer-managed encryption keys) on AWS KMS, an allowed workspace is identified by its compartment ID. It belongs under the condition key `kms:EncryptionContext:anthropic:compartment_uuid`, with the operator `StringEqualsIfExists`:

```json
"StringEqualsIfExists": {
  "kms:EncryptionContext:anthropic:compartment_uuid": ["<COMPARTMENT_UUID>"]
}
```

This fragment sits in the `Condition` block of the `AllowAnthropicCMEKCrypto` statement, next to the organization check. To get the value for your analytics workspace, read `compartment_id` from the Get Workspace endpoint, or copy **Compartment ID** from the Data retention page in the Claude Console.